**Getting charts in Claude Code**

Charts are now available in Claude Code in two ways. A user can request one directly from Claude Code, and a user can see charts placed beneath the metrics results that MCP (Model Context Protocol) servers return. Anthropic provides both through a new mod that is built into Claude Code, and its name is easel.